A Primary Owner on a Claude Team or Enterprise plan whose emailed export link no longer opens can get a fresh one by running the export again with the "Export Data" button. Such links last 24 hours from creation and might be usable a single time, which is why the file from a Claude organization data export is best saved immediately.